**Can I query cost data programmatically, or is it dashboards only?**

*We build a weekly spend report, and I'd rather not screenshot anything. We're on Claude Models on Google Cloud (Anthropic managed).*

Both options exist. For an automated report, query the Usage and Cost Analytics API, which is in beta. For a quick look, the Claude Console has a **Usage** page and a **Cost** page.

Check permissions before you wire up the job: among the three predefined IAM roles, `roles/claude.admin` is the only one that allows the usage and cost calls. These endpoints use the base URL without the workspace. The older Usage and Cost API (legacy) offers only its usage endpoint on this platform.